**Q: I'd love to use a plugin when Claude runs in CI. Do I need my own install step before the action?**

The Claude Code GitHub Action handles installation itself through two optional inputs. `plugin_marketplaces` lists the Git URLs of plugin marketplaces, and `plugins` lists the names of plugins to install before execution. Both are newline-separated lists, so multiple entries go one per line.

```yaml
- uses: anthropics/claude-code-action@v1
  with:
    anthropic_api_key: ${{ secrets.ANTHROPIC_API_KEY }}
    plugin_marketplaces: "https://github.com/anthropics/claude-plugins-official.git"
    plugins: "code-review@claude-plugins-official"
```

Entries in `plugins` use the form `plugin-name@marketplace-name`. Take the marketplace name from the marketplace's own manifest, not from its repository URL.